**The Claude Code download after an app update**

The Claude Code download that follows a Claude Desktop update became something sessions wait for in v6.6395.0 (2026-11-17). Before that change, a session could start a much older copy of Claude Code left on the computer. Third-party deployments differ in two ways: only Code sessions wait, and an older copy still starts if the download doesn't finish in time.